Lucía leads a front-end team. After long Claude Code sessions that nobody watched, she often finds style violations and type errors piled up across many edits, and she cleans them up by hand at the end. She would like those problems caught as the edits happen.

A post-tool-use hook in Claude Code fits her need. It can lint and type check after every edit, so each change gets checked without waiting for the end of the run.

To have Claude act on the result, the hook should exit with `exit 2` when a check fails. That feeds the failure straight back to Claude, which reads it and fixes it without Lucía asking. Because the check is a hook, it fires on every run whether or not anyone requests it.